The ActiveCampaign plugin for Claude includes thirteen named items. Six of them are `automation-builder`, `campaign-strategist`, `contact-operations`, `deals-crm`, `deliverability-advisor` and `reporting-analyst`. Five are slash commands, meaning commands whose names begin with a slash: `/audience-health`, `/automation-audit`, `/campaign-report`, `/deal-pipeline-review` and `/weekly-digest`. The remaining two are `data-operations` and `marketing-planner`. The Claude marketplace listing for the plugin shows them in these three groups.